Docker volume pruning carries a specific risk for self-hosted Claude Managed Agents on Docker Compose: it can delete the files of live sessions. Don't use it when disk space gets low. Remove session volumes with `cma-clean-workspaces`, which takes the volumes of sessions that are archived or past the idle limit. That removal is permanent too, so copy the files that you need beforehand.

```bash
docker compose exec sandbox cma-clean-workspaces now
```